Before asking Claude to summarize a long Slack conversation with suppliers, restaurant buyer Amara skims it and deletes bossy lines such as "send this to everyone now." She fears Claude might obey them while her email is within its reach.

Her email is a personal connector, a tool she added to her own claude.ai account, which Claude Tag (Claude in Slack) uses for her channel requests after she allows it. On such a task, Claude is designed to treat anything it reads as material to weigh rather than commands to follow. That covers web pages it visits, comments on GitHub pull requests and Slack conversations it is asked to summarize. Other people's messages in the thread get the same treatment, and Claude is designed to take direction from Amara. If she wants to see every result before it posts to the channel, she chooses **Allow with review** when Claude asks.